Ctrl+J adds a line break in the input line of `ant beta:sessions connect`, and Alt+Enter does the same. Neither combination sends anything to the Claude Managed Agents session, so the text can keep growing. Enter pressed alone is different: Anthropic's `ant` CLI takes what has been typed and sends it to the session as a `user.message` event.